Claude Security, in beta on Enterprise plans, isn't limited to GitHub. A project, which is the set of repositories that Claude scans for vulnerabilities, can be created from repositories on GitHub.com or GitHub Enterprise Server. It can also be created from repositories on other Git servers, which Claude Security reaches with an auth token. Publicly accessible self-hosted Git servers are included in that second group.